In the `journal-entry-prep` skill of Anthropic's Finance & Accounting plugin, the typical approval matrix splits non-recurring or manual journal entries into three bands by amount. The accounting manager approves those under $50K, the controller approves those from $50K to $250K, and the CFO or VP Finance approves those over $250K. The skill adds that an organization should set these thresholds based on its own materiality and risk tolerance.